**Locating a recorded element after the page has changed**

A task recorded once may be replayed on a page whose layout has shifted, or in an environment unlike the one used for recording. Anthropic's article "Best practices for computer and browser use with Claude" (May 13, 2026) handles this with intentional redundancy. A selector, meaning a CSS selector or XPath, holds up better against layout changes. If it breaks, Claude can fall back on the recorded x and y position as a visual cue. Saved viewport width and height let those positions be scaled for the playback environment. All three values belong to each recorded step in the pattern that Claude in Chrome names "Teach Mode".